**Who enforces the output shape after we leave Claude Opus 5?**

*I inherited a service whose parser has no error handling, since the API always gave us schema-shaped output on Claude Opus 5. The organization has customer-managed encryption keys. We're moving to Claude Fable 5.2 soon.*

Your own code has to take over that job. What the service relies on is structured outputs, requested through `strict: true` on tools and `output_config.format` for JSON responses. In an organization with customer-managed encryption keys (CMEK), Claude Opus 5 supports structured outputs and Claude Fable 5.2 doesn't.

For each request you move to `claude-fable-5-2`, remove both `strict: true` and `output_config.format`. Then add validation in the application, so the output is checked before your parser consumes it.